Priya is writing a setup script for her company's Anthropic organization, and one step should run only when the Compliance API is switched on. So far she has been messaging an administrator each time to ask whether it is.

The Claude API can answer that question directly. The Get Compliance Settings endpoint, `GET /v1/organizations/compliance_settings`, retrieves the organization's Compliance Settings, a resource whose `state` field reflects whether the Compliance API is enabled for that organization. Her script can call it and branch on the result.

```bash
curl https://api.anthropic.com/v1/organizations/compliance_settings \
    -H 'anthropic-version: 2026-10-21' \
    -H "Authorization: Bearer $ANTHROPIC_API_KEY"
```

If her organization has a parent organization, the state she reads is inherited from the parent's configuration, or is `enabled` when the Compliance API is on for her organization by itself.